The 3D printers in a prototyping shop are driven by a workstation on the bench, and the slicing software is installed there. The shop's PHP developer wants an agent's commands to execute on that workstation while AWS still operates and bills the agent service.

Claude Managed Agents on Amazon Bedrock (beta) allows this. The agent's built-in tools run in a sandbox that can be in your AWS account or on your own machine, and each session chooses one. For your own machine, create the session with its environment ID set to your Amazon Bedrock project's self-hosted environment ARN (Amazon Resource Name).

The field's spelling depends on the SDK language: `environmentID` in PHP, `environmentId` in Java, `EnvironmentID` in C# and Go, and `environment_id` in Python. Skills and session files in Amazon S3 are an AgentCore Runtime option, so here they live in the sandbox.